**Q: I picked the wrong KMS key when attaching to a Claude Platform workspace. Where's the detach button?**

There isn't one. Attaching a customer-managed encryption key (CMEK) to a Claude Platform workspace is permanent. You can't take the key off the workspace, and you can't put a different key in its place.

Don't delete the AWS KMS key as cleanup, either. Once a key is deleted, Anthropic has no way to recover the data that key protects.

For future workspaces, review your choice under **Encryption key** on the Claude Console's Data retention page before committing. After **Save**, the Console asks you to tick a checkbox confirming you've read the CMEK documentation and then click **Confirm**.